A C# bedtime-story app streams Claude's text onto the screen. One story halts halfway: the API had already returned a 200, then sent an error event in the stream, and the app's `AnthropicApiException` block did not run.

In the Claude C# SDK, `AnthropicApiException` covers every error response. An error event inside a stream has a separate class, `AnthropicSseException`. To handle both in one place, catch `AnthropicServiceException`, which covers every error response and every stream error event.

```csharp
try
{
    await StreamStoryAsync(); // the app's own streaming call
}
catch (AnthropicSseException) { OfferToRestartStory(); }
catch (AnthropicApiException) { ShowRequestFailed(); }
```

The other SDKs divide things differently. In Python, `APIStatusError` catches an error event in a stream and also every error response. In TypeScript, the class for a stream error event is `APIError`. The SDK does not retry an error in a stream, so the story app decides for itself what happens next.